**When Consensus pulls up a paper inside Claude, how much do I get to see about it? I need to judge whether a study is worth reading.**

The Consensus connector for Claude lets you review paper details such as the authors, the journal, the year, the citation count, the abstract, and the DOI (digital object identifier, a persistent ID for a paper). Its marketplace listing attaches the words "when available" to this list, so you should not expect every paper to come with a complete record. For a first screening, the abstract tells you what the study is about, while the journal, year, and citation count show where and when it appeared and how often it has been cited.